**Q: I defined a tool, and the Claude API response came back with `stop_reason` set to `tool_use` instead of a final answer. Doesn't Claude run the tool itself?**

In this workflow, your code runs it. A `stop_reason` of `tool_use` means Claude determined that a tool is needed and generated a tool use request. You then do three things:

1. Extract the tool name and input from Claude's request.
2. Execute the tool client-side, in your own code.
3. Send the results back to Claude in a `tool_result` content block.

This client-side sequence is the one described in the Claude documentation used by the Claude Cookbook guide "Retrieval augmented generation", published July 2, 2024.